**Platform availability of Claude's legacy usage and cost endpoints**

*We use Claude through more than one platform. How do I find out whether the old spend and usage reports work on each of them?*

Read the page for the legacy Usage & Cost Reports at `https://platform.claude.com/docs/en/manage-claude/usage-cost-api.md`. It describes the two legacy Claude Platform endpoints, `usage_report` and `cost_report`, and it says which platforms offer them, so you can check each of yours against that list. A docs URL that ends in `.md` returns Markdown, which makes the page easy to read from a terminal:

```bash
curl https://platform.claude.com/docs/en/manage-claude/usage-cost-api.md
```

Wherever the endpoints are offered, you call them with `curl`, because the SDKs do not include them.